**Reference card: which `values.yaml` key does what in the MCP tunnel chart**

This card maps operator goals to keys in the Anthropic Helm chart (version 2.1.0) for MCP tunnels on Claude Platform, a research preview. "Programmatic access" means that the chart's setup component provisions credentials through Workload Identity Federation.

| Goal | Keys | Notes |
|---|---|---|
| Name an existing tunnel | `tunnel.id` | Chart 2.0.0 moved this from `api.wif.tunnelId`. When coming from 1.x, move the `tnl_...` value and delete the old key first. An unset value is safe, because the setup component reuses the ID in the `mcp-tunnel` Secret when it re-runs, but an explicit one keeps the file accurate. |
| Adjust the proxy | `gateway.config.*` | Values pass through to the proxy configuration file. Typical fields are `upstream.allowed_ips`, `log_level` and `upstream.tls`. The chart always sets `listen_addr`, `tls.cert_file` and `tls.key_file`, so your values for those do nothing. |
| Block inbound traffic to the proxy pod | `networkPolicy.ingress.enabled` | It is already `true`. |
| Limit outbound traffic | `networkPolicy.egress.enabled`, `networkPolicy.egress.mcpServers` | Set the first to `true`, and fill the second with pod label selectors or CIDR ranges that cover the upstream MCP servers. `networkPolicy.egress.cloudflaredEgressCIDRs` separately allows cloudflared to reach the tunnel edge. |
| Use another identity provider | `setup.extraVolumes`, `setup.extraVolumeMounts`, `api.wif.tokenFile` | This replaces the default projected ServiceAccount token with an OIDC token from SPIFFE, Vault or a cloud-SDK sidecar, for example. The setup component reads the path in `ANTHROPIC_IDENTITY_TOKEN_FILE`, which the chart sets from `api.wif.tokenFile`. |
| Time certificate renewal (programmatic access only) | `serverCert.cronSchedule`, `serverCert.renewBefore` | The defaults are `0 0 * * *` UTC and 30 days. The CronJob, named with the Helm `fullname` plus `-cert-renew`, runs `setup renew-cert` daily and acts only inside that window before expiry. |